Tomás is a freelance consultant troubleshooting a RavenDB cluster. He plans to let an AI agent pull diagnostic details, and one thing makes him pause: connection strings can contain secrets, and he would like to know whether those secrets come back in plain view in the results.

The marketplace listing for the RavenDB plugin for Claude addresses this directly: "Connection-string secrets are masked in the returned JSON." The plugin is a local, read-only MCP diagnostics server for RavenDB with 21 tools, and JSON is the structured text format in which it returns results. Tomás points the server at the cluster, and where the output includes a connection string, its secrets appear masked. The statement is specifically about connection-string secrets, so he does not read it as a promise about other content, such as logs or read-only data.